Liability for lost use, lost data or lost profits connected with using or running Pillow 11.3.0 is excluded by its license, whether the action is one of contract, negligence or another tortious action. The same paragraph excludes liability for special, indirect and consequential damages and disclaims every warranty, the implied ones of merchantability and fitness included. The parties making this disclaimer are Secret Labs AB and the author. The wording belongs to the MIT-CMU License (HPND), as it appears in the third-party notices of Anthropic's GitHub repository anthropics/skills.